# Self-test: Compliance API responses for claude.ai chats

Each question concerns the Compliance API endpoints that Claude Enterprise organizations use for chats, artifacts and documents.

**1. Your parser has a branch for `tags` being `null`. When does it run?**
Never. `tags`, the object of user-set labels on a chat, is `{}` for an untagged chat, a chat in a project, a deleted chat (`deleted_at` set), or an organization not eligible for tags. Project tags are never placed there, and a chat that leaves a project shows its own tags again.

**2. One chat on a List chats page has tags that the API can't read. How many chats do you receive?**
None from that request. The whole page fails with a 503 error. Get chat messages also returns 503 for unreadable tags. Retry with backoff.

**3. In a cloud session, Claude delegated work to a subagent that made web calls. Where are those calls?**
In the remote session transcript, with nothing marking them as a subagent's. Get chat messages shows the delegation, its result, and the files and artifacts that the subagent created or sent. Calls inside a skill or a further subagent that the subagent runs are not always returned.

**4. Which identifier fetches an artifact's text, and in what form?**
The `version_id` from an assistant message's `artifacts` array, not the stable `id`; every version has its own. The reply is JSON, with that version's exact text in `content`, plus `title` and `artifact_type`.

**5. What does `GET /v1/compliance/apps/code/artifacts/{artifact_id}/content?multi_file_format=zip` return for a Claude Docs document?**
A ZIP archive of its current text, with one Word (.docx) file for each tab holding text. Comments, uploaded files and edit history are left out. This download is in beta.